**Image token formula for Claude**

The image token formula gives the number of tokens that an image counts as when it is sent to Claude through the Claude API:

```
tokens = ⌈width / 28⌉ × ⌈height / 28⌉
```

The ⌈ ⌉ brackets mean that each division is rounded up to a whole number before the multiplication. For an image of 1000 × 1000 pixels, 1000 / 28 rounds up to 36, so the image counts as 36 × 36 = 1296 tokens.